# How to list memory versions on Amazon Bedrock with curl

List Memory Versions is a beta endpoint of the Claude API on Amazon Bedrock. It returns the version history of a memory store, where each version records one change to a memory: `created`, `modified` or `deleted`.

**Step 1. Set the environment.** The command below reads five variables: `AWS_REGION`, `MEMORY_STORE_ID` (a `memstore_...` value), `AWS_ACCESS_KEY_ID`, `AWS_SECRET_ACCESS_KEY` and `AWS_SESSION_TOKEN`.

**Step 2. Build the URL.** The call is a GET. The AWS region belongs in the host name, `bedrock.$AWS_REGION.amazonaws.com`, and the store ID belongs in the path, `/anthropic/v1/memory_stores/$MEMORY_STORE_ID/memory_versions`.

**Step 3. Send the request.**

```bash
curl https://bedrock.$AWS_REGION.amazonaws.com/anthropic/v1/memory_stores/$MEMORY_STORE_ID/memory_versions \
    -H 'anthropic-version: 2026-10-21' \
    -H 'anthropic-beta: managed-agents-2026-04-01' \
    --aws-sigv4 "aws:amz:$AWS_REGION:bedrock" \
    --user "$AWS_ACCESS_KEY_ID:$AWS_SECRET_ACCESS_KEY" \
    -H "x-amz-security-token: $AWS_SESSION_TOKEN"
```

Two headers in this command are specific to Anthropic. `anthropic-version` is set to `2026-10-21`, and `anthropic-beta` is set to `managed-agents-2026-04-01`. The last three lines carry the AWS authentication.

**Step 4. Read the result.** A 200 response is a JSON object with two top-level keys. The `data` array holds the memory version objects for this page, newest first. The `next_page` key holds an opaque pagination cursor that starts with `page_`, or `null` once no results remain. To continue, send the cursor back in the `page` query parameter. A page holds 20 versions by default, and `limit` accepts values from 1 to 100.